Thinking of it as a limit on reaching the server, a developer at a moving company gives Claude calls 20 seconds. Short packing tips succeed. Full room-by-room moving plans time out, even on a fast office network.

For a non-streaming request, the Claude API sends the response headers only once the response is complete. The `timeout` option in the Anthropic TypeScript SDK therefore covers the whole time that Claude takes to respond, plus the reading of the response body. A plan that takes more than 20 seconds to produce exceeds the limit, and the SDK retries it, twice by default.

The long call needs a limit sized for the whole reply:

```typescript
await client.messages.create(
  {
    max_tokens: 1024,
    messages: [{ role: "user", content: "Plan a three-bedroom move" }],
    model: "claude-opus-5-6"
  },
  { timeout: 120 * 1000 }
);
```

Any `timeout` value also disables the SDK's check for long requests.